Some of Marcus's samples were sequenced far more deeply than others, and as the lab's bioinformatician he wants the model to account for that. The scvi-tools skill's sysVI reference, from the bio-research plugin in anthropics/knowledge-work-plugins, treats different sequencing depths by adding depth as a continuous covariate, a numeric per-cell variable handed to the model at setup. Marcus first stores a log-transformed total count per cell in `log_counts`, then passes that column through `continuous_covariate_keys`, together with `layer="counts"` and `batch_key="sample"`.

```python
adata.obs["log_counts"] = np.log1p(adata.obs["total_counts"])

scvi.model.SCVI.setup_anndata(
    adata,
    layer="counts",
    batch_key="sample",
    continuous_covariate_keys=["log_counts"]
)
```

This matches the reference's model-choice table, which recommends scVI with covariates for the scenario of different sequencing depths. The code reads from `adata.obs["total_counts"]`, so that column has to be there, and `np` is NumPy.